The Seats page belongs to the tenant admin portal of Claude for government. Tenant administrators use it to divide a billing account's pool of purchased seats among the organizations that the account funds. A seat entitles one person to use Claude. The division applies to accounts that have a pool, and it is made separately for each billing account.